A support engineer built an assistant that answers questions about her team's runbooks. Each time someone asks about a runbook, the AI model first calls a "fetch document" tool, waits for the result, and only then answers. She wants the text to be in front of the model from the start.

Resources in the Model Context Protocol (MCP) fit this need. A resource is information that an MCP server exposes so that it can be included directly in a prompt, with no tool call required to reach the data. She exposes the runbooks as resources on her MCP server, her client reads the one that is needed, and its content goes into the prompt. This is a more efficient way to give an AI model context than having it request the data through a tool.